A ski-resort operations agent checks snowfall, lift status and staffing through tools, then recommends which runs to open. Its developer sees careful reasoning up front and none after the snowfall numbers arrive, exactly when a rethink would matter.

With extended thinking on the Claude API (the deprecated setting that fixes a thinking budget through `budget_tokens`), that is the default: Claude thinks a single time, at the start of the turn. Thinking after tool results requires interleaved thinking, which is a beta. The developer enables it by sending `interleaved-thinking-2025-05-14` with the request.

The beta doesn't work on every model. The extended thinking reference lists the models where it takes effect, so the developer should confirm the agent's model is among them. Claude Opus 4.6 is one that ignores the beta; on that model, adaptive thinking is the option to use.